**The `delta` field of a Claude Code MessageDisplay hook**

`delta` holds the text that a Claude Code MessageDisplay hook is given to work on: the lines of the assistant message completed since the previous batch, with their terminating newlines, for example `"delta": "Here is the plan:\n"`. It always contains whole lines, with one exception: the final batch may stop mid-line. In Agent SDK and `claude -p` runs, the hook is called a single time per message, and `delta` then carries the entire message.